**Q: I've been reading the support-desk as-tool plan and it sounds like wrapping diagnostics as a tool might be temporary. Is that a fair take?**

It is, on one condition. The as-tool plan in anthropics/single-agent-loop-kit puts an open question to the example's diagnostics team: can `fetch_device_logs` filter by level, or return only ERR and WARN lines? If it can, the plan says the verdict for `diagnostics` becomes `fold` with a better tool, and the as-tool change is a stopgap. Folding means the subagent goes away and its work moves into the main agent. According to the plan, only 7 of the 900 log lines matter (5 ERR and 2 WARN), so filtering would drop the read to a few hundred tokens. The plan leaves the question unanswered.